Something puzzles a student in an operating systems course. A Linux sandbox forbids creating local sockets, yet its own network helpers depend on them. How can both be true?

Anthropic Sandbox Runtime (srt) resolves this through ordering: it applies its seccomp syscall filter, which blocks Unix socket creation, in two stages. The first stage happens before the filter is in force.

In that stage, the outer bwrap (bubblewrap, the Linux sandboxing primitive srt uses) creates the sandbox with filesystem, network and PID namespace restrictions. Then the network bridging processes, which are socat, start inside the sandbox. They need Unix sockets, and they run without the seccomp filter. The wrapper waits until both listen.

Only afterwards comes the second stage, in which the `apply-seccomp` binary applies the filter and executes the user command.